Doctolib does not treat its default Claude Code configuration as fixed: Anthropic's case study says the healthcare company's team revisits it as new models arrive. Describing the setup at the time of the case study, Doctolib Staff Engineer Nicolas Klarman said, "The Opus plan mode currently brings the best setup possible between quality of results and cost optimization."